# Briefing for Claude Enterprise admins: changes announced October 8, 2026

Anthropic's October 8, 2026 announcement leaves admins with several settings to review and one migration to arrange.

**New beta products are off until enabled.** Claude Dashboards builds dashboards from company data, and Claude Motion builds animated explainers. In Enterprise organizations both are off by default. An admin can turn them on in Organization settings > Artifacts.

**Docs, Slides, and Design switch on by default.** The announcement gave October 15 as the date when these three tools turn on by default. Admins could also enable them ahead of that date.

**Encryption keys and templates.** Artifacts in Claude now support CMEK (customer-managed encryption keys). Admins also choose which artifact templates their organization uses.

**Collaboration and outside sharing.** A team and Claude can work on the same doc, deck, design, or dashboard. Slides, designs, dashboards, and animations can be shared with people outside the organization, or with anyone who has the link, but only if the admin allows it.

**Design systems need one migration.** Anthropic is folding the standalone Claude Design site, claude.ai/design, into Claude, and the site stays open until December 14. Clicking "Migrate team design systems" on the Artifacts page in Claude starts the move. A single migration brings over every design system in the organization. The originals are left unchanged in the standalone version until it closes.